While setting up a recipe research assistant, a developer learns that Claude can run code to sift search results before reading them. Assuming that this needs to be switched on, she hunts for an opt-in header and adds a sandbox tool that the app has no other use for.

Neither step is needed. The Claude API feature is dynamic filtering, and it is built into web search and web fetch versions dated `_20260209` or later, on Claude 4.6 and later models, including Fable and Mythos. It activates automatically, with no beta header and no separate declaration of the `code_execution` tool. These definitions are sufficient:

```json
{
  "tools": [
    { "type": "web_search_20260318", "name": "web_search" },
    { "type": "web_fetch_20260318", "name": "web_fetch" }
  ]
}
```